**Worked Example: One Customer Counted Twice in QuickBooks**

Suppose a contractor connects only QuickBooks and asks Claude for a pulse, the report produced by the business-pulse skill in Anthropic's Small Business plugin. The skill's double-count rule says to pick a single revenue source and name it, since summing the ledger, a processor, a storefront, and a POS (point-of-sale system) inflates revenue, sometimes by more than double, and costs the report the trust of an owner who spots it. With one ledger connected, that rule is easy to satisfy. The skill warns that picking one source is still not enough.

Imagine that one customer, called Customer A here, has several jobs recorded beneath it. According to the skill, the QuickBooks sales-by-customer summary returns two rows for any customer with sub-customers or jobs:

| Row | Label | Figure |
|---|---|---|
| Parent summary row | Customer A | the customer's sales |
| Total row | Total for Customer A | the identical figure |

The top-customer list built into the report includes both rows, so it carries the duplication too.

A ranking taken straight from these rows shows Customer A in two places, under its own name and again as "Total for" that name. Any concentration figure, meaning a measure of how much of sales comes from the largest customers, is overstated when computed from them.

The correction comes before any ranking or summing. Claude is told to drop each row whose metadata type marks it as a total and to keep the parent summary row, which leaves Customer A appearing once. The skill calls the duplication "a guaranteed error on any book that uses jobs or sub-customers," and adds that in the trades this describes most books.